# Comparing Four Zoom Contact Center Lifecycles

The Zoom plugin, a partner-built Claude plugin in the anthropics/knowledge-work-plugins GitHub repository, gives a separate lifecycle for each Contact Center web runtime in its reference "Web Lifecycle and Event Model". Placed side by side, the lifecycles differ in how they start and in how they finish.

| Runtime | First step | Last step |
|---|---|---|
| Contact Center App (Zoom Client) | Configure SDK capabilities | Maintain engagement-scoped state |
| Web Campaign SDK | Load script with API key | Subscribe/unsubscribe to SDK events |
| Video Client | Create client | Handle `video-start` and `video-end` events |
| Smart Embed | Load Smart Embed iframe | Map engagement and contact data to CRM/app entities |

The middle steps separate them further. In the reference's account, the Contact Center app spends them gathering information: it reads the running context, reads the engagement context and status, and then subscribes to events. It is the only lifecycle with five steps, and each of the others has four.

For the Web Campaign SDK, the middle is a wait followed by action. The integration waits for `zoomCampaignSdk:ready` and calls methods after that event.

The Video Client is initialized with an entry identifier, plus metadata if wanted, and video is started as the third step.

Smart Embed works by answering the iframe it loaded. The integration listens for `message` events coming from the iframe and responds to init, search and control requests. It is also the only one of the four whose lifecycle includes mapping engagement and contact data onto CRM or app entities.